**Should every alias point at the beta namespace?**

*The tool runner in the Claude C# SDK is beta, so I figured `MessageCreateParams`, `InputSchema` and `Model` should all be aliased to `Anthropic.Models.Beta.Messages`. Correct?*

Two out of three. Anthropic's C# example for the tool runner (the beta helper that runs your tools and manages the request/response cycle) aliases `MessageCreateParams` and `InputSchema` to their `Anthropic.Models.Beta.Messages` versions, but it points `Model` at `Anthropic.Models.Messages.Model`, with no `Beta` in the path. That alias is what `Model.ClaudeOpus5_6` resolves through. Alongside the aliases sit four ordinary imports: `System.Text.Json`, `Anthropic`, `Anthropic.Helpers.Beta` and `Anthropic.Models.Beta.Messages`.

```csharp
using System.Text.Json;
using Anthropic;
using Anthropic.Helpers.Beta;
using Anthropic.Models.Beta.Messages;
using MessageCreateParams = Anthropic.Models.Beta.Messages.MessageCreateParams;
using InputSchema = Anthropic.Models.Beta.Messages.InputSchema;
using Model = Anthropic.Models.Messages.Model;
```